**Q: I heard the Zoom Meeting SDK helper for arranging participant videos in gallery view only works on Windows. True?**

True. The Zoom plugin's Windows Meeting SDK guide marks `ISetVideoOrderHelper` as Windows-only. This helper batch-sets the video order in gallery view, which is useful for arranging participant videos in a specific layout.

Because of the platform limit, the plugin's example code wraps the `GetSetVideoOrderHelper()` call, and later use of the helper, in `#if defined(WIN32)` guards. It also checks the returned pointer for null before continuing.

```cpp
#if defined(WIN32)
IMeetingVideoController* videoCtrl = meetingService->GetMeetingVideoController();
if (!videoCtrl) return;

ISetVideoOrderHelper* orderHelper = videoCtrl->GetSetVideoOrderHelper();
if (!orderHelper) return;
#endif
```